Context editing, the beta Claude API feature that selectively clears content from conversation history, is eligible for zero data retention (ZDR). The eligibility comes with a condition: restrictions apply to Covered Models. Both kinds of context edit, tool use clearing (`clear_tool_uses_20250919`) and thinking clearing (`clear_thinking_20251015`), are applied in real time.